Anthropic's Entra app supports eight per-user extension attribute keys for the Claude Office add-in. `gateway_token` holds a per-user API key, for rotation, and `gateway_url` routes teams to different gateways. `gcp_project_id` puts teams on different GCP projects, while `gcp_region` is a data-residency override. `google_client_id` and `google_client_secret` give a team a different OAuth client, which is uncommon. `aws_role_arn` and `aws_region` assign different Bedrock roles by team. The app issues `extn.*` token claims for no other attribute, so a value stored under another name never reaches the add-in.